**`notifications/cancelled` on Streamable HTTP**

`notifications/cancelled` is neither required nor expected when a Model Context Protocol (MCP) client cancels a request on Streamable HTTP by closing its stream. Specification revision 2026-07-28 made the act of closing the SSE response stream cancel the request (SEP-2575). Servers MUST treat a client disconnect as cancellation. The rule is stated specifically for the Streamable HTTP transport.